Both `javascript_exec` and `file_upload` ship disabled in the browser toolset, a beta class in Anthropic's Python and TypeScript SDKs. They are its gated members (a member is an action Claude can call). Turning on either one obliges you to pass a `confirm` approval callable, or the constructor raises a configuration error. TypeScript accepts `confirm: null` without raising that error, but the resulting toolset is unusable: the SDK refuses each call to any member, gated or not.